A parking garage operator's developer sketches a small cache table with columns for session, token and expiry time. He plans to keep his occupancy agent from signing in to the gate-control MCP server on every run.

With a workload authorization grant (a `wag` credential, in beta in Claude Managed Agents), the table is unnecessary, because Anthropic obtains and renews access tokens. The first call that needs a token triggers the request. Anthropic asks for a fresh one when the token nears expiry or when the server returns a 401.

Tokens are held per agent and per credential, not per session. Twenty sessions of the occupancy agent that use the gate-control credential share a single token. If the operator adds a billing agent that uses the same credential, that agent receives an access token of its own.